Grouping the failures of a Claude API Message Batch by kind requires the error type of each failed request. With the Ruby SDK, first select the entries whose result type is the Symbol `:errored`. Then go through `error` twice before reading `type`, which gives the full path `result.error.error.type`. The example collects the affected `custom_id` values under each error type.

```ruby
failures = Hash.new { |hash, key| hash[key] = [] }
client.messages.batches.results_streaming(batch.id).each do |entry|
  result = entry.result
  failures[result.error.error.type] << entry.custom_id if result.type == :errored
end
```